The date `2026-10-21` in a traced agent listing identifies the API version of the request. It appears in the example output of `ant --debug beta:agents list`, where `ant` is the Claude API's CLI, agents are a beta resource, and `--debug` prints the HTTP exchange to stderr. Nothing on that command line supplies the date, yet the request includes it in this header:

```text
Anthropic-Version: 2026-10-21
```

The header holding the value is `Anthropic-Version`.